At an advertising agency, junior staff keep opening half-finished campaign projects in Claude to colleagues, and the studio manager wants them to stop until they've settled in. She also wonders what happens to the projects they have already shared.

Two capabilities in custom roles on Claude Enterprise plans cover this. Share projects is the ability to share projects with other users, groups or the organization. Public projects is the ability to share projects with everyone in the organization. An Owner can leave these out of the juniors' role in Organization settings > Roles, which takes effect for members whose role is "Custom" and who have no other custom role granting them.

Turning Share projects off doesn't change existing shares, so the campaigns already shared stay shared. Also, the new version of projects (beta) can't be shared.